**`default_config` under `tools.agent_toolset_20260401`**

The `tools.agent_toolset_20260401.default_config` block appears in the `anthropic_beta_agent` data source, which retrieves a Managed Agents agent through the public beta Anthropic Terraform provider. It sits directly under `agent_toolset_20260401`, outside the `configs` path. Its schema lists two read-only attributes: `enabled`, of type Boolean, and `permission_policy`, a nested block that gives the permission policy for tool execution.

```
tools.agent_toolset_20260401.default_config
  enabled            (Boolean)
  permission_policy  (Attributes)
```